# Worked example: dating Claude API features in the Anthropic C# SDK

A maintainer inherits a C# service built on the Anthropic C# SDK and must work out the earliest SDK version that covers its five requirements.

**Requirement 1: Claude Sonnet 4.5 with context management, plus Agent Skills.** Version 0.1.0 (2025-10-27) added both. It also added `claude-opus-4-1-20250805` and dropped older deprecated models. Claude Opus 4.1 was itself marked as deprecated later, in 12.26.0 (2026-06-05).

**Requirement 2: cache entries that last one hour.** Cache Control with a 1-hour TTL (time to live) became generally available in 0.1.0, so the minimum doesn't move.

**Requirement 3: `context-1m-2025-08-07`.** This was another 0.1.0 addition, but it was a beta, and the maintainer records it as one.

**Requirement 4: structured outputs.** Support for the structured outputs beta came with 10.0.1 on 2025-11-18, which raises the minimum to 10.0.1.

**Requirement 5: Claude Opus 4.5 with Effort.** Both were added in 10.3.0 on 2025-11-24. Advanced tool use features, Autocompaction and Computer Use v5 were part of that release too.

| Requirement | Added in | Running minimum |
|---|---|---|
| Claude Sonnet 4.5, Agent Skills | 0.1.0 | 0.1.0 |
| 1-hour TTL Cache Control (generally available) | 0.1.0 | 0.1.0 |
| `context-1m-2025-08-07` (beta) | 0.1.0 | 0.1.0 |
| Structured outputs (beta) | 10.0.1 | 10.0.1 |
| Claude Opus 4.5, Effort | 10.3.0 | 10.3.0 |

The earliest version that covers all five is 10.3.0, and two of the requirements relied on betas in those releases.